**Q: I'm early in my career and curious how the job changes once agents write the code. Has anyone at Datadog described what engineers do instead?**

Sesh Nalla, VP of engineering at Datadog, described it in a July 2026 claude.com article about the company's use of Claude Code: "You're no longer writing the code; you're shaping the work." In his account, shaping the work means deciding what the agent should see, what tools it should have, what success means, and how failure should be detected. He compared the shift to everyone being "promoted three levels up into the management chain," and added that this is something people didn't sign up for, because they're engineers.